Claude Fable 5 gives developers two reasons to review an existing setup. The first is behavior: it differs from Claude Opus 4.8 in several ways, and those differences might require updates to prompts or scaffolding. The second is capability: it is generally more capable than prior models on almost all tasks, which makes this a good moment to re-evaluate which instructions, tools, and guardrails are still needed.